**`inferenceSessionLifetimeSec` in Claude Desktop**

`inferenceSessionLifetimeSec` times a re-authenticate banner for Claude Desktop users who sign in to an LLM gateway with single sign-on. Its value is a length of time in seconds. The key does nothing beyond timing that banner: when its time runs out, the app doesn't sign anyone out. The real limit on a sign-in belongs at the identity provider, where it must apply to refresh tokens and count from the moment the user signs in. Match the key to that limit so the banner appears before users reach it.